# Design note: when one Claude Code mod intercepts another

Calls that a mod makes through the Claude Code mods API can pass through the hooks of other mods. Two cases matter to JavaScript mod authors: model requests and notifications.

## Model requests

Hooking the `model.complete` event gives a mod access to other mods' requests. For a request with a text `prompt` and neither the `tools` nor the `from` option, the event `e` exposes these fields:

| Field | Content | Present |
| :- | :- | :- |
| `e.prompt` | String; for an array, the blocks' text joined in order | Always |
| `e.system` | String built the same way | When the caller passed `system` |
| `e.promptBlocks` | The caller's array | When `prompt` was an array |
| `e.systemBlocks` | The caller's array | When `system` was an array |

Arrays of blocks, which carry the caller's prompt cache breakpoints, require Claude Code v2.1.292 or later.

An intercepting mod edits the text by handing `next` a copy of the event with a different `prompt` or `system`. Position matters. Text added at the end preserves the caller's breakpoints, as in this line, where `NOTE` is the mod's own string:

```javascript
next({ ...e, prompt: e.prompt + NOTE })
```

## Notifications

`$.ui.notify(text)` sends a notification from the user's terminal, and another mod's hook on `ui.notify` can stop it in two ways that look different to the caller. A hook that answers in Claude Code's place without sending makes the call resolve to `{ isSent: false, reason }` with the reason `refused`. A hook that returns `{ deny }` makes the call reject.

A caller therefore needs both a check on `isSent` and a rejection handler. A rejection alone doesn't identify another mod as the cause, since the call also rejects for a `text` that isn't a string and for a failed write to the terminal.